**Q: My Claude Agent SDK agent read a project file and I never wrote an allow rule for that. How did it get approved?**

Some calls don't need a rule. At the allow rules step, the fifth of six in permission evaluation, Claude Code approves calls such as a file read inside your working directories or a read-only Bash command without one.

That step is also where Claude Code checks `allow` rules, which come from `allowed_tools` and settings.json. Most calls that match a rule are approved, but there are exceptions. A bare `Edit` entry, for instance, auto-approves most calls to that tool, while exceptions include `Edit` and `Write` calls on protected paths in a local session and the actions no mode auto-approves.